A web app using the Zoom Meeting SDK needs a backend that produces signatures, and Zoom provides an official sample for that job. The SDK Key and Secret go into a `.env` file copied from `.env.example`, after which `npm install && npm run start` launches the endpoint. The code is obtained by cloning Zoom's `meetingsdk-auth-endpoint-sample` repository:

```bash
git clone https://github.com/zoom/meetingsdk-auth-endpoint-sample --depth 1
```